A unified student profile gathers records from multiple disconnected school systems into one view of a student. Because the information is sensitive, it has to be processed securely. Anthropic's customer case study lists both results, the integration of data into such profiles and the secure processing that protects it, among the things that the education company Panorama delivers with Claude in Amazon Bedrock.